Last week a university's central IT script read security control results for every Claude Enterprise organization on campus. Today one faculty's organization answers 404, although the script uses the parent organization's key.

The first thing to check is whether the Security posture page, which compares Claude settings with Anthropic's recommended controls, has been turned off for that organization. While it is off, the Compliance API's Security posture endpoint returns 404 for the organization until the page is turned on. A key for the parent organization gets the same 404.

A page that is on does not guarantee results. For some organizations the endpoint returns 404 even when the page has not been turned off and all three availability conditions hold: Claude Enterprise plan, Security posture available, and the Compliance API enabled on the parent organization. The script should handle a 404 per organization and continue its loop.